While filling in a connect form for an internal inventory API, Tomás finds that he can't click the button that would let a colleague supply the secret. He had already limited the credential to a few URL paths.

That limit explains it. In Claude Tag, where a connector gives Claude its own credential to act in a tool from Slack, setup links support only the Bearer and Basic credential types, and they can't carry path prefixes. With any other type, or with path prefixes set, **Copy setup link for another admin** is unavailable.

If his credential is Bearer or Basic, Tomás can send the link without prefixes and restrict paths after he approves the submission. He opens the **⋮** menu on the credential's row in the connector page's **Access from** table and selects **Edit**. Where the credential has an allow rule, the **Edit connection** dialog restricts it by HTTP method and path.